**Opening a linked trace from the lite report**

A developer using the lite hill-climb report follows a trace link and looks for a JSON list in which every item is a `{role, content}` turn. Finding that shape means the file passes. Someone using the full viewer for `/claude-api hillclimb` looks instead for separate turn cards rather than one blob of text, and can also run `build-report.mjs <flow> --check` to have common format mistakes flagged with no rendering. Both manual inspections are forms of the trace spot-check done each round.